**I'm new to this. Can someone show me a plain curl command that deletes a memory store with my Anthropic API key?**

This request deletes a memory store through the Claude API's beta endpoint:

```bash
curl https://api.anthropic.com/v1/memory_stores/$MEMORY_STORE_ID \
    -X DELETE \
    -H 'anthropic-version: 2026-10-21' \
    -H 'anthropic-beta: agent-memory-2026-07-22' \
    -H "Authorization: Bearer $ANTHROPIC_API_KEY"
```

Set `MEMORY_STORE_ID` to the store's ID, which looks like `memstore_...`, and set `ANTHROPIC_API_KEY` to your key, which is sent as a bearer token. The `-X DELETE` flag selects the HTTP method, and the `anthropic-beta` header names the beta.

Be careful before running it. The deletion is irreversible, and it removes all of the store's memories and memory versions along with the store.